Every morning Sofia, a freelance data analyst, opens Claude Code and immediately changes the model to the one she prefers for her notebooks. She wants fresh sessions to begin on that model without the extra step.

The Claude Code environment variable `ANTHROPIC_DEFAULT_MODEL` sets the model that new sessions start on by default. It requires Claude Code v2.1.236 or later, so Sofia needs an installation at that version or newer. An `export` in the shell would last only for one terminal session. A value under the `env` key of a settings file applies every time `claude` runs, however it was launched. She edits `~/.claude/settings.json`, creating the file if it doesn't exist:

```json
{
  "env": {
    "ANTHROPIC_DEFAULT_MODEL": "<model>"
  }
}
```